`identity-provider-alias` is the client policy condition that lists the deployment's identity provider in a Keycloak realm for self-hosted Claude Managed Agents. The policy applies a client profile, and the profile contains a `jwt-claim-enforcer` executor that limits the `platform` claim to `managed_agents`. Only workload authorization grants carry `platform`, so requiring it makes up for the `typ` check that Keycloak doesn't perform. The administrator adds the profile and then the policy that applies it.